`version` is an optional field on an agent update in Claude Managed Agents (beta), and its value must be at least 1 when present. Supplying it makes the update conditional on the agent still being at that version. A mismatch returns a 409 error, and this holds even when the fields in the request already equal the stored values. To recover, reread the agent and retry.